Idriss Benguezzou, a French industrial-software engineer with a Master's in data/AI, and Adam Hnaien, a self-taught engineering student, built the factory maintenance system ARIA after meeting in the teammate-finding Discord channel of Anthropic's Built with Opus 4.7 Claude Code hackathon. Both have on-the-floor industrial experience. They spent all of the hackathon's second day in planning mode with a GitHub Project board, scoping every milestone, issue and acceptance criterion before writing the first line of code.